**We run Claude Code in auto mode with the sandbox on. If one shell command needs to reach a host, does approving it open that host for everything else the agent runs?**

No, not with the per-command `allowed_domains` that Claude Code 2.1.271 added. It applies to the Bash, PowerShell and Monitor tools when auto mode and sandboxing are used together. The hosts that a command needs are reviewed along with the command itself, and they are opened for that one command alone, so access granted to one command doesn't carry over to the next. Any host other than the ones reviewed with the command is refused.